**Test fixtures for a Compliance API Activity Feed parser**

A parser tested only against fully populated entries will break on some real ones. These four fixtures cover account-level activities, meaning activities tied to a member's account with a `null` `organization_id`.

**Fixture 1: device and step-up events.** Include `trusted_device_enrolled`, `trusted_device_credential_rotated`, `trusted_device_revoked`, `step_up_authentication_succeeded`, `step_up_authentication_failed`, and `step_up_credential_enrolled`. All six are account-level, and the feed records them only for members whose email domain the parent organization has verified.

**Fixture 2: placeholder actor fields.** Until about 17:00 UTC on November 13, 2026, the feed could also record account-level activities for members on unverified domains. Those entries are still in the feed, and their actor fields come back masked:

```json
{
  "ip_address": "0.0.0.0",
  "user_agent": "UNKNOWN"
}
```

Assert that the parser treats both values as placeholders.

**Fixture 3: two kinds of settings change.** Build one `claude_user_settings_updated` entry with a `null` `organization_id` and another with a value. The first is account-level. The second belongs to its organization and is outside the account-level rules. Add a variant of the first for a member on an unverified domain, where every `previous_value` and `current_value` is `null`.

**Fixture 4: restored details.** Most masked details return once the domain is verified, so test an entry in both states. Do not verify a real domain just to produce test data. When the parent organization requires SSO, completing **Verify your domain(s)** in the Set up single sign-on (SSO) guide extends that requirement to the new domain for the same products. Every address holder, member or not, must then use SSO, and people absent from the identity provider cannot sign in.